The completion badge for Claude Academy's AI Fluency for Students course is earned by taking the course's final quiz. That quiz is located in the lesson that follows Lesson 5, "Being the human in the loop." Learners who have finished Lesson 5 are directed to move on to the next lesson and take the quiz there to get the badge.